For a grant-writing assistant, a developer wants funder requirements as JSON, each traceable to the passage it came from. His prototype enables citations and also starts Claude's reply with an opening brace to coax out JSON. Then he adds a schema in `output_config.format`.

That field turns on JSON outputs, part of structured outputs on the Claude API, and it conflicts with both techniques. Citations interleave citation blocks with text, which strict JSON schema constraints cannot accommodate, so enabling them alongside `output_config.format` returns a 400 error. Message prefilling is also unavailable in a JSON outputs request; the schema now sets the format, so the brace should go.

Web search behaves differently: the request succeeds, yet the JSON carries no citations. With server tools such as web search, read the JSON from the last `text` block, because earlier blocks can hold text or JSON written around the tool call.